**I'm building a lookup from error codes to causes for Claude Tag Bundle changes. Do the organization restrictions have a precedence order?**

Yes. In the Claude Tag API (beta, Claude Enterprise only), the first restriction that describes the organization determines the response, and later ones have no effect on it. The order is:

1. A restricted compliance configuration, such as zero data retention
2. Use of a customer-managed encryption key (CMEK)
3. Approval for CMEK, or a setup in which Anthropic cannot rule out such a key
4. Data stored outside the US
5. Not being enabled to run Claude's sessions in the cloud

An error therefore doesn't reveal whether restrictions lower on the list also apply. For a full answer on what an organization can change, ask its Anthropic account team.